**AuthResult values in the Zoom Windows SDK example**

`AuthResult` is the type of the value passed to `onAuthenticationReturn`, the authentication callback of the Zoom Windows SDK. The example in the Zoom plugin for Claude handles five values by name. `AUTHRET_SUCCESS` means the app is authenticated. `AUTHRET_KEYORSECRETEMPTY` means the SDK key or secret is empty, `AUTHRET_JWTTOKENWRONG` means the JWT token is invalid, `AUTHRET_OVERTIME` is an authentication timeout, and `AUTHRET_NETWORKISSUE` is a network connection issue. Anything else is printed as an unknown error.

```cpp
case AUTHRET_SUCCESS:
    std::cout << "[AUTH] Authentication successful!" << std::endl;
    g_authenticated = true;
    break;
```